The setup component of a Claude Enterprise MCP tunnel issues the proxy's server certificates, each with a 90-day lifetime. It refuses a certificate authority (CA) that expires sooner than that. This matters when you supplied a CA and its key, through `caSecret` on Helm or `--ca-dir` on Docker Compose: such a CA stops being acceptable to setup well before its printed expiry date. Complete its replacement while more than 90 days of validity remain, since the tunnel stack doesn't renew the CA for you.